**I called `GET /v1/files/{file_id}` expecting my file back and got information about the file instead. Did I do something wrong?**

The call worked as designed. In the Claude Files API, that route is GetFile, and it returns the file's metadata. Downloading the content is a separate operation, DownloadFile, with `/content` appended to the path:

```
GET /v1/files/{file_id}           GetFile (metadata)
GET /v1/files/{file_id}/content   DownloadFile (content)
```

The SDK method name for GetFile makes the distinction explicit: it is `retrieve_metadata`, which is worth knowing if you were searching for a plain `retrieve` like the one on Managed Agents resources. Neither route needs a beta header, since the Files API is out of beta.